# Review comments on a plan for an unattended Claude Code run

A teammate proposed handing Claude Code several hours of work, leaving it alone, and skimming the output afterward. These are the reviewer's comments.

**On the goal.** The ambition is reasonable. Pointing Claude Code at hours of work, walking away and then checking the outcome with confidence is exactly what the Claude Academy course Claude Code in Action sets out to teach. The plan covers the walking away but is thin on the checking.

**On how the work is run.** Claude Code supports hands-on steering, where you direct the session yourself, and it supports autonomous goal and loop runs. The proposal assumes an autonomous run without saying why. Please state the reason this task suits an autonomous run over hands-on steering. The course teaches how to make that choice.

**On summaries.** The plan says nothing about compaction, which produces summaries during a long session. Compaction in Claude Code can be directed so that those summaries keep what matters. List what has to be kept for this task and direct compaction accordingly.

**On verification.** A skim does not match this run. Unsupervised Claude Code runs should be verified in proportion to how little they were watched, and under this plan nobody watches at all. That puts the run at the end of the scale that needs the most checking, so please budget review time to match.